A genealogy research assistant shortens old messages before each new request to the Messages API, and it corrects misspelled surnames in earlier turns. Its developer finds that `thinking` blocks in those conversations are being invalidated. She suspects the rewriting, but the edits are scattered across several helper functions and she can't say which ones matter.

The `claude-api` skill, an open-source Agent Skill of reference material for building with the Claude API, has a subcommand for this problem. Its preserved thinking migration works in three parts: it finds the history edits that invalidate `thinking` blocks, measures them, and fixes them.

She types the subcommand in Claude Code, which bundles the skill:

```text
/claude-api preserved-thinking-migration
```

Moving to a newer Claude model is a separate job, handled by `/claude-api migrate`.